**Showing what a managed agent says, uses and waits for**

To follow a managed agent's run on Claude Platform, an app needs Claude's text, its tool picks, and the moment it stops to wait for input. Text arrives as `agent.message`, tool picks as `agent.tool_use`, and the stop as `session.status_idle`. The Python SDK (beta namespace) yields all three while iterating within the open stream:

```python
with client.beta.sessions.events.stream(session_id=session.id) as stream:
    # kickoff message is sent here
    for event in stream:
        if event.type == "agent.tool_use":
            print(f"\n[tool] {event.name}")
        elif event.type == "agent.message":
            for block in event.content:
                if block.type == "text":
                    print(block.text, end="", flush=True)
        elif event.type == "session.status_idle":
            print(event.stop_reason.type)
            break
```

Check that stop reason before treating the work as done.